To save money, a developer trimmed the instructions for a busy product review classifier down to about 480 tokens. The classifier runs on Claude Haiku 5.5 and sends those same instructions all day long, and he plans to cut them further.

Going longer may be cheaper. Prompt caching on the Claude API reuses a stored prompt prefix, but only when the prompt reaches the model's minimum cacheable length, which is 512 tokens on Claude Haiku 5.5. At 480 tokens, every request pays the regular input price. When a frequently reused prompt is slightly too short, expanding it to the minimum can cost less overall, because cache reads cost much less than uncached input tokens. He could add a couple of labeled example reviews to pass 512 tokens, mark the end of the static content with `cache_control`, and confirm that `cache_read_input_tokens` rises above 0 on later requests.